**Q: I'm a fairly new analyst on a state government security team, and I'd love to try Claude for defensive work in GovCloud. Who actually submits the request?**

That falls to your account owner or an admin. Anthropic's November 30, 2026 announcement says account owners and admins can apply through Anthropic's Cyber Verification Program (CVP) to give their security teams access. The program covers Claude Mythos 5.2, Claude Opus 5.5 and Claude Sonnet 5.5 for cyber defense through Amazon Bedrock in AWS GovCloud (US). Keep in mind that Mythos 5.2 carries additional eligibility requirements beyond verification, and Anthropic notes that not every applicant will qualify.